**Q: Why does `fetch()` to my own API fail from inside my MCP app widget, and what should I use instead?**

Cross-origin requests are blocked in the widget's iframe, even when the API is yours. The `build-mcp-app` skill in the `mcp-server-dev` plugin says to route the request through `app.callServerTool()`, a method of the `App` class in `@modelcontextprotocol/ext-apps`. It calls a tool on your MCP server directly, bypassing Claude, and returns the tool result:

```js
const result = await app.callServerTool({
  name: "fetch_order_details",
  arguments: { orderId: "1234" },
});
```

The skill suggests this method for data fetches that don't need Claude's reasoning, such as pagination, detail lookups and refreshes.